**`dismissed` has more than one cause**

`dismissed` is a `decision` value on `admin_connector_request_resolved`, a Claude Enterprise activity in the Compliance API's Activity Feed. It's written when a key or an owner denies a member's connector request, and equally when a block is set on a connector. The connectors currently blocked from requests come from the beta Connectors API (unavailable with HIPAA readiness enabled). A Compliance Access Key with `read:compliance_org_data` can read them while the Compliance API is on:

```bash
curl --fail-with-body -sS \
  "https://api.anthropic.com/v1/organizations/connector_request_blocks" \
  -H "x-api-key: $ANTHROPIC_COMPLIANCE_ACCESS_KEY" \
  -H "anthropic-version: 2026-10-21" \
  -H "anthropic-beta: ce-connectors-2026-09-16"
```